**Q: I've got a job that needs dozens of subagents working in the background, with one combined answer at the end. Is there something in the TypeScript Agent SDK built for that?**

The `Workflow` tool fits this need. It runs a dynamic workflow, which is a script that orchestrates many subagents in the background and returns one consolidated result. The tool is available in Agent SDK v0.3.149 and later.

Every field of `WorkflowInput` is marked optional in the type, but a call must include at least one of `script`, `name` or `scriptPath`. These supply the workflow as inline script text, as the name of a built-in or saved workflow, or as a path to a script file on disk.